**I'm thinking of a hook that runs our whole test suite after every edit Claude makes, plus one that pings me for approval on risky steps. Good plan?**

Anthropic's AI-native SDLC playbook advises against both during the build. A hook runs on every action that matches it, so build-phase hooks should be fast and scoped to the file that changed. Heavier checks, the full test suite among them, belong at the commit or the PR. The approval hook belongs later too, with the gates in Stage 5: Deploy. The reason given is that an approval prompt during the build puts a person back on the critical path of all the sessions running in parallel.